# Pre-upgrade checklist: tool settings before pointing an agent at a different Claude model

Two tool settings on the Claude API depend on the model. Review both before changing the model name, because a mismatch in either returns a 400 `invalid_request_error`.

## Computer use version

- [ ] Identify the computer use tool version that the agent sends.
- [ ] Verify that the target model accepts it. The version's beta header gives no exemption. Claude Opus 5.5 on the Claude API, for instance, replies with a message starting `'claude-opus-5-5' does not support tool types: computer_20251124.`
- [ ] If the target model supports the computer use toolset, swap `computer_20251124` or `computer_20250124` for `computer_toolset_20260801`. The rename is one step, and the remaining migration changes must also be made.
- [ ] To stay on an older version, look up the earlier tool version listed for that model and platform. Such a version may not exist.

## Forced tool use

- [ ] Search for `tool_choice: {"type": "any"}` and `tool_choice: {"type": "tool", "name": "..."}`, the two values that force a call. Include token counting requests, which are rejected in the same way.
- [ ] Determine whether the target model supports forcing. A model without that support returns `tool_choice: type "tool" and "any" are not supported for this model.` and takes `auto` (the default) or `none`.
- [ ] Where forcing is unsupported, move to `auto` and match each former forced call to its purpose:

| Purpose of the old forced call | Replacement under `auto` |
|---|---|
| Reply must arrive as fixed-shape JSON | Structured outputs |
| Tool arguments must fit the schema | Strict tool use |
| A particular tool should run | Request it in a `user` message, then check that Claude called it |